**Moving monitoring setup off preview calls**

Grace, a platform engineer, uses PHP to manage where her organization's Claude monitoring data gets sent. Her team prefers stable calls to preview ones, and she has been waiting to switch this script over.

The resource is telemetry destinations, and version 1.22.0 of the Anthropic PHP SDK (2026-12-16) added support for it outside beta. Grace can call the generally available version from that release on.

Staying on the beta resource does not keep the old behavior. In the same release, the beta telemetry destinations resource stopped sending a beta value by default, took on the same fields as the generally available API, and lost its deprecated fields. Before upgrading, Grace checks her field reads: `last_error`, `last_error_at` and `last_success_at` sit under `delivery_health.traces`, and a delete response has `telemetry_destination_id` instead of `id`.